JSON Schema 2020-12 is the dialect assumed for a Model Context Protocol (MCP) tool's schemas when none is stated. The default applies, in the 2026-07-28 version, to the `inputSchema` that describes a `Tool`'s parameters and equally to the `outputSchema` that describes its structured output. An author who writes parameters in draft-07 instead has to say so, by adding `"$schema": "http://json-schema.org/draft-07/schema#"` to the `inputSchema`. The key that overrides the default dialect is `$schema`.